Developers at a logistics company keep reporting that their Claude Code cloud sessions lose their place partway through `/code-review`. The administrator checks her self-hosted hosts and finds v2.1.304 installed.

That version falls inside a known range for the Claude Code self-hosted runner, which is in public beta on Team and Enterprise plans. From v2.1.299 through v2.1.308, the runner released a session once the startup timeout passed without a `user` or `assistant` message, and it did so even in the middle of a turn. The startup timeout is the limit set by `--startup-timeout-min`, 15 minutes by default.

The fix is an upgrade to v2.1.309 or later. She needs to update two things: the runner, which executes the sessions on her hosts, and the child binary that it launches for each session.